Mei is troubleshooting odd behavior in a Python project and launches Claude Code with customizations switched off, using `--safe-mode`. She leaves her usual `--agents` argument on the command line, expecting the test-writer subagent it defines to come along. That subagent is nowhere to be found, and no error explains why.

This is expected. Claude Code ignores `--agents` entirely when `--safe-mode` is passed, and likewise when the `CLAUDE_CODE_SAFE_MODE` environment variable is set. Because the flag is ignored, a broken value does not produce `Error: Invalid --agents configuration:` either, so a clean start in safe mode tells her nothing about whether her definitions are valid.

To use the subagents defined with `--agents`, Mei launches `claude` without `--safe-mode` and makes sure that `CLAUDE_CODE_SAFE_MODE` is not set in her environment.